An automation platform that connects accounting, email and calendar services has passed three thousand available actions. Its developer maintains a homemade classifier that guesses which handful of definitions to give Claude for each request.

The tool search tool on Claude Platform targets catalogs of this size. It lets Claude work with thousands of tools by discovering them and loading them on demand, so a request about invoices leads Claude to find and load what it needs at that point.

Tool search is a server tool. Anthropic's infrastructure runs it, and the platform writes no handler code for the search itself. The actions that the developer defined remain client tools: when Claude calls one with a `tool_use` block, the platform's application runs it and returns the `tool_result`.